**Q: Which release of the Anthropic TypeScript SDK do I need for Claude Managed Agents? And is the advisor tool in the same one?**

They came one day apart, in consecutive releases. Version 0.86.0 of the Anthropic TypeScript SDK (the anthropic-sdk-typescript repository), dated 2026-04-08, added support for Claude Managed Agents. The advisor tool followed in version 0.87.0 on 2026-04-09, and it was added as a beta.

A project pinned to 0.86.0 therefore has Managed Agents support but predates the beta advisor tool, and a project on 0.85.0 or earlier predates both. If you want the two together, 0.87.0 is the earliest version that includes them.